**What goes in the URL and what goes in the body of a raw Bedrock request to Claude**

When a developer builds a request to Claude on Amazon Bedrock by hand with cURL, the parameters are split across two places. Three fields travel as JSON: the conversation in `messages`, the limit in `max_tokens`, and the version as `"anthropic_version": "bedrock-2023-05-31"`.

```text
URL:  https://bedrock-runtime.us-west-2.amazonaws.com/model/us.anthropic.claude-opus-5-6/invoke
Body: {"anthropic_version": "bedrock-2023-05-31", "max_tokens": 1024,
       "messages": [{"role": "user", "content": "Hello, world"}]}
```

The model ID, prefix included, sits between `/model/` and `/invoke` in the address. That is the `bedrock-runtime` path `/model/{model-id}/invoke`.